**`$ANTHROPIC_GOOGLE_CLOUD_PROJECT` and `$ANTHROPIC_GOOGLE_CLOUD_WORKSPACE_ID`**

`$ANTHROPIC_GOOGLE_CLOUD_PROJECT` and `$ANTHROPIC_GOOGLE_CLOUD_WORKSPACE_ID` are the shell variables that name the Google Cloud project and the workspace in Anthropic's curl example for Create a Memory, a beta Claude API endpoint, on Google Cloud (Anthropic managed). Both appear inside the URL path:

```
https://claude.googleapis.com/v1/projects/$ANTHROPIC_GOOGLE_CLOUD_PROJECT/locations/global/workspaces/$ANTHROPIC_GOOGLE_CLOUD_WORKSPACE_ID/invoke/v1/memory_stores/$MEMORY_STORE_ID/memories
```

That example includes no `anthropic-workspace-id` header. The Claude Platform on AWS example works differently and passes its workspace ID in that header.